**The `/setup` entrypoint of the `mcp-proxy` image**

`/setup` is the entrypoint that makes the `mcp-proxy` image act as the setup component for MCP tunnels on Claude Platform (research preview). The programmatic-access compose file defines it as the `setup` service, shown here in part:

```yaml
setup:
  image: us-docker.pkg.dev/anthropic-public-registry/images/mcp-proxy@sha256:d243d30642d39857a0579e465cb3b9bf3ae7c1141e83143bb6856777a31467a5
  entrypoint: ["/setup"]
  command:
    - init
    - --api-url=https://api.anthropic.com
    - --output=dir:/data
    - --token-version=1
  volumes:
    - ./data:/data
  profiles: ["setup"]
```

Its output directory, `/data`, is backed by the host's `./data` folder. The service is launched with `docker compose run --rm setup`.